**Turning a Python function into a tool for a Claude-backed agent**

An ordinary function that multiplies two integers can become something a LlamaIndex ReAct agent calls while working through a question. The Claude Cookbook's March 2024 notebook writes such functions with typed parameters, a return type and a one-line docstring, then converts each of them in a single statement. The conversion is done by `FunctionTool.from_defaults(fn=...)`, with `FunctionTool` imported from `llama_index.core.tools`.

```python
from llama_index.core.tools import FunctionTool

def multiply(a: int, b: int) -> int:
    """Multiply two integers and returns the result integer"""
    return a * b

multiply_tool = FunctionTool.from_defaults(fn=multiply)
```